**Worked example: preparing files and a request for Clinical Trial Forecast**

An analyst wants to run Clinical Trial Forecast, Anthropic's skill for Claude Science, on a trial with the placeholder identifier NCT01234567.

She creates a fresh run folder, since each trial needs its own: a run resumes from whatever it finds in `outputs/`. The folder's full path may hold only letters, digits and `. _ - /`.

```
mkdir -p ~/trial-forecast/uploads/records ~/trial-forecast/uploads/docs ~/trial-forecast/outputs
```

The trial's own ClinicalTrials.gov record is required, as API v2 JSON. She downloads it into `uploads/records/`:

```
curl -o ~/trial-forecast/uploads/records/NCT01234567.json "https://clinicaltrials.gov/api/v2/studies/NCT01234567?format=json"
```

Records of similar trials and of other drugs in the class go beside it. Papers, protocols, analysis plans and regulatory reviews go in `uploads/docs/` as text, Markdown or HTML, because the run accepts PDF and Word files but cannot search them. She copies every file in, as symbolic links and hidden files are ignored.

With Delegation on, she starts a session in her project and fills in the request template:

```
Run the clinical-trial-forecast skill: read its SKILL.md, part B, and follow it.

RUN SETTINGS
Run folder: <the full path of your run folder, for example /home/you/trial-forecast>
Size: test
Files: in uploads/: records/ holds <how many> ClinicalTrials.gov records (the trial's own among them); docs/ holds <how many and what kind of> documents
Data access allowed: files only
Concurrency: at most 8 helpers at once, 16 at full size

TRIAL
<the NCT id>

QUESTION (the person's request, verbatim)
Goal: <what you want estimated>
What counts as success: <for example, the trial meets its primary endpoint as pre-specified>
Decision the forecast informs: <what you will do with the number>
Audience: <who reads the report>

BACKGROUND (confidential, supplied by the person; optional)
none
```

NCT01234567 goes under TRIAL, and the optional confidential background can stay as `none`.